**In which Claude SDK does taking over a turn from the tool runner loop stop the tool with no strings attached?**

Java. A take-over means inspecting the tool call in the message the runner (beta) yields, then sending the assistant message and a `tool_result` for every call yourself. In Java you do it with `runner.setNextParams(...)`, and it stops the function with no added condition.

The other SDKs where it works come with caveats. Ruby's `feed_messages` stops the function, but `max_iterations` doesn't count those turns. The `pushMessages` take-over in TypeScript and PHP stops it only if you push a `tool_result` for every call. In Python and C# the function still runs, and Go has no take-over. Limit the number of turns in Java as well.